**Context editing, compaction, memory. Quick way to tell which one a given problem calls for?**

For a long-running agent on the Claude API, first ask whether the problem sits inside one session or spans several.

Within a session:
- **Context editing** prunes stale turns by clearing old tool results and thinking blocks.
- **Compaction** summarizes earlier context server-side when the conversation nears the context window limit.

Across sessions:
- **Memory** provides persistence through files that Claude reads and writes in a memory directory.

They aren't mutually exclusive, and many long-running agents use all three. A coding agent might clear outdated test output with context editing, rely on compaction when a session nears the limit, and keep project notes in memory for the next day.